Completing every sub-task of a story in Canopy does not move the story itself; the parent keeps the status it had. What changes is the counter on the parent, which goes from 0/3 to 1/3 to 3/3 as three sub-tasks are checked off. Each sub-task is also identified by an issue key of its own. This is the expected behavior in the sub-task test scenario of `prompts/canopy/BUILD_PLAN.md`, the specification of the Canopy project management app in the archived anthropics/riv2025-long-horizon-coding-agent-demo GitHub repository.